**The header pair shared by every vault update example**

Whether a vault update goes to `api.anthropic.com`, Claude Platform on AWS or Google Cloud (Anthropic managed), Anthropic's curl examples use the same API version and the same beta value. A vault is the Managed Agents beta's credential store for agent sessions, and it is changed through Update a Vault (`POST /v1/vaults/{vault_id}`). The version date is `2026-10-21` and the beta is `managed-agents-2026-04-01`, which gives these headers:

```
anthropic-version: 2026-10-21
anthropic-beta: managed-agents-2026-04-01
```